Someone who wants to work on Canva designs by talking to Claude, whether to create a design, edit it, review it, resize it or check it against a brand, can do so through a plugin in the Claude plugin marketplace. These tasks are requested in natural conversation, and the plugin handles them by linking Claude with Canva's MCP server. Connecting to that server is required. The plugin is listed under the name Canva.